The Admin API and the Usage and Cost API both appeared in the Claude Platform release notes for August 18, 2025. The Usage and Cost API was a new release that let administrators monitor their organization's usage and cost data programmatically. The Admin API gained a new endpoint on the same day, and its purpose was retrieving organization information.